The Wiley Scholar Gateway Connector, offered in the Claude marketplace, works by searching current literature from Wiley journals. Its listing says the search serves to deliver evidence-backed answers, meaning answers supported by published research, and that these arrive with complete source metadata, the descriptive information identifying each work that an answer draws on.